**What the refresh sample retries, and when**

A request that timed out is never resent by Anthropic's full Linked billing refresh sample (Claude Platform OAuth, beta), and arithmetic guarantees it. The sample waits 10 seconds for an answer, yet permits a second request only in the first 4 seconds, early enough to land inside the 30-second window for a replaced refresh token. Connecting to `auth.claude.com` gets 2 seconds. When just the write to your secret store fails, the write is repeated and the refresh is not. The Python names for these limits are:

```python
REQUEST_TIMEOUT = httpx2.Timeout(10, connect=2)
SECOND_REQUEST_DEADLINE_SECONDS = 4  # keep this under the 10-second read timeout
```